**We've paid several AWS Marketplace invoices for Claude Platform on AWS, yet the tier badge in the Console looks the same as on day one. Did we never move up?**

The badge can't tell you. On the Claude Console **Rate limits** page it reads **Custom tier** for every organization on Claude Platform on AWS, whichever usage tier the organization is on, so an unchanged badge says nothing about your progress.

New organizations are placed on the Start tier. From there, an organization can move to a higher usage tier automatically as it builds a history of paid AWS Marketplace invoices, and a higher tier brings higher rate limits and a higher monthly spend cap.